**Decision guide: getting Claude to think between tool calls**

Suppose an agent built on the Claude API queries a database, and the next action depends on what the query returns. The feature for this is interleaved thinking: Claude reasons about each tool result before it proceeds. How you obtain it depends on the thinking mode and the model.

**Does the request use adaptive thinking?** With `thinking: {"type": "adaptive"}`, where Claude determines when and how much to think, there is nothing to add. Interleaving comes with the mode.

**Does it use manual extended thinking?** This legacy mode is `thinking: {"type": "enabled", "budget_tokens": N}`, where the budget is a target for thinking tokens. Interleaving here needs the beta header `interleaved-thinking-2025-05-14`, which works on four models:

- Claude Sonnet 4.6
- Claude Opus 4.5
- Claude Sonnet 4.5
- Claude Haiku 4.5

**Is the model Claude Opus 4.6?** It offers both thinking modes, but adaptive is the only one that interleaves on it. Choose adaptive if the agent must think between calls.

**Is the model Claude Sonnet 4.6?** Both routes are open. Manual extended thinking plus the header functions, but the header is deprecated on this model. Adaptive thinking gives interleaving without it.

**Is the model Claude Opus 4.5, Claude Sonnet 4.5 or Claude Haiku 4.5?** These support manual extended thinking only, so the beta header is the route. Claude Opus 4.5 is deprecated on Anthropic-operated platforms, and Claude Sonnet 4.5 is retired except on Amazon Bedrock (`bedrock-runtime`).